**Our services authenticate to each other with SPIFFE certificates. Which credential does a workload actually hand over when it wants to reach the Claude API?**

It hands over a JWT-SVID, the signed JSON Web Token form of its SPIFFE identity. Under Workload Identity Federation (WIF) with SPIFFE, the workload fetches a JWT-SVID and presents it to Anthropic's token-exchange endpoint to authenticate to the Claude API. The certificates you mention are X.509-SVIDs, and WIF does not accept them. If your workloads receive only X.509-SVIDs today, make JWT-SVIDs available to them before you federate, and request each one with the audience `https://api.anthropic.com`.